A tech lead at a shipping company had two competing designs for a rebuilt service and a small team already stretched by writing tests by hand. He did not want to commit to one design and discover its flaws later. Anthropic's Code Modernization Playbook describes two benefits of working with agentic coding tools like Claude Code that bear on his situation. The first is automatic edge case discovery and test generation, which the playbook says improve quality while reducing manual burden. The second is the ability to explore design alternatives quickly. By evaluating multiple approaches and understanding their trade-offs before committing to implementation, teams can, in the playbook's view, make better architectural decisions.